Snapshots is a Granola feature that extends what Claude can see through the Granola plugin. Granola is an AI notepad for meetings, and its plugin gives Claude notes, AI summaries and full transcripts (transcripts need a Business or Enterprise plan). The Claude Marketplace listing says that with Snapshots turned on, Claude can also see the slides, charts and designs that were shared in the user's meetings.